**Planning note: the waits in a user profile rollout on Google Cloud and Microsoft Foundry**

Sending a user profile ID attributes a Claude request to one end customer. Two cloud platforms have steps that must be finished before that request goes out, and a launch plan should give each one its own slot.

*Once per Foundry setup: the confirmed link.* For Claude in Microsoft Foundry deployments hosted on Anthropic, the thing that gets linked is the organization holding your Foundry resource. You start it by giving your Anthropic account team two values, the resource's Azure tenant ID and the ID of the organization that creates your user profiles. Their confirmation is the signal to proceed. Shipping early fails: a request with the ID of a profile from your Claude API organization returns a `400` while the link is missing. After confirmation, send the ID in the `anthropic-user-profile-id` header.

*Once per Google Cloud project: link, then report.* On Claude Models on Google Cloud (Google managed), every project that sends IDs is linked to the profile-creating organization first. Afterward, let your account team know which projects those are. A provider that offers zero data retention (ZDR) has an earlier step: check how to keep ZDR off a Google Cloud project before linking a project meant for end customers who aren't eligible. You can't unlink a project yourself.

*Once per end customer: propagation.* A freshly created profile may need a minute or more to arrive at Claude Models on Google Cloud (Google managed). Put the creation call in the sign-up flow, so it doesn't run immediately ahead of the customer's first request.